**The `order` parameter on List Events (Amazon Bedrock)**

`order` is an optional query parameter of the beta List Events endpoint for Managed Agents sessions on Amazon Bedrock. It sets the sort direction and accepts two values, `asc` and `desc`. The sort key is each event's `processed_at` timestamp. Leaving the parameter out gives `asc`, which is chronological order. This request reverses the direction:

```
GET /anthropic/v1/sessions/{session_id}/events?order=desc
```